The cold-start interview of Anthropic's commercial-legal plugin (claude-for-legal repository), the first-run conversation that learns how a team works, includes a question about NDA triage. As the nda-review skill quotes it, the interview asks: "When someone finishes an NDA triage, what do you want them to do with the output? I'll add that as a standing instruction at the end of every review."